**Worked example: one failing test in the tinyexpr port**

Run 2 of the Claude Code Migration Kit took place on 2026-06-11 in Claude Code on a developer workstation. It ported tinyexpr, a zlib-licensed C expression parser of about 730 lines with a function-pointer-heavy core, to Rust. The operator was a non-engineer who followed only the kit's docs. The kit's author was firewalled, which turned each documentation gap into a logged finding rather than a question.

**Symptom.** One test failed, `test_syntax`, with an error-position mismatch.

**Check the referee.** The first question was whether the test itself was correct. The C binary confirmed all 14 expected error positions, so the translated test was exonerated.

**Trace the divergence.** Two port bugs turned up. The second was an identifier-start mismatch: `_` was accepted where C's `isalpha()` rejects it.

**Find the root cause.** Both bugs shared a silent gap in the rulebook, the set of rules the translation follows. tinyexpr signals allocation failure and structural parse errors with the same sentinel, NULL, and the translation had mapped the two alike.

**Amend and sweep.** After the rule was amended, a sweep located the same pattern in three further places that no test exercises. A single failure had led to one amended rule and four corrected sites, which the kit's run notes cite as evidence for the fix-the-rule-not-the-instance loop.

**Final state.** The port was complete, with 11/11 translated integration tests passing. Re-running the original C smoke suite scored 4,930/4,930 with zero inherited failures. The code retained 23 TODO(port) markers and 1 BUG(port) marker, all accounted for.